**Q: We've locked down shell access for our agent in the TypeScript Agent SDK. Then I noticed `Monitor` can run scripts too. Is that a way around our Bash permission rules?**

It isn't. When the built-in `Monitor` tool runs a command, it follows the same permission rules as the `Bash` tool. `Monitor` runs a background source and delivers each event to Claude, and its `command` option runs a script and emits one event per stdout line. A watch on `tail -f app.log` is therefore subject to the rules that govern that command in `Bash`.

This statement is about the `command` source specifically. `Monitor` also has a `ws` source, which opens a WebSocket and requires Claude Code v2.1.195 or later, so check WebSocket permissions separately.